# Support Reply: "I Tried to Stop My Coordinator and Every Agent Stopped"

*A reply to a developer who runs a multiagent session in Claude Managed Agents, where work is spread over a primary thread and other threads.*

Hello,

The behavior you saw is expected. Your TypeScript call sent the interrupt with no target:

```ts
await client.beta.sessions.events.send(sessionId, {
  events: [{ type: 'user.interrupt' }],
});
```

Leaving out `session_thread_id` does not mean "primary thread only". In a multiagent session, that event interrupts each thread that has not been archived, and the primary is simply one of them. When you want to halt exactly one thread, pass that thread's `session_thread_id` with the `user.interrupt`.

You also asked why you could not look the interrupt up by ID afterward. Interrupt events may have empty IDs in the current implementation, so an ID search can come back with nothing. Find the event by its `processed_at` timestamp and by the IDs of the events around it.

Your second report has a different cause. You sent another interrupt later in the day and found no trace of it at all. At that moment the session was idle with `stop_reason: budget_reached`, meaning that all of its threads were paused at the spending cap set by the session's budget. An interrupt sent in that state is accepted and then ignored. It is never persisted, it is missing from the event list, and the timestamp technique cannot help because nothing was recorded. It would not have ended an open dynamic workflow run either, since the budget had already paused any such runs. To continue that session, raise or remove its budget.